Suppose a team on Amazon Bedrock tunes token spending for Claude Opus 5.6 in Managed Agents and wants the same control in Messages API requests there. That model is not listed for it on the Messages API, and neither are Claude Fable 5.2, Claude Mythos 5.2, Claude Opus 4.6, Claude Opus 4.5, Claude Sonnet 5.6 or Claude Sonnet 4.6, although Managed Agents lists all of them. Moving the other way, Claude Mythos 5 appears for the Messages API but not for Managed Agents. The feature whose coverage splits this way is the effort parameter.